A technical librarian experimenting with document lookup has one narrow question: how well does the fetching step perform when it is tested apart from the rest of the system? The Retrieval Augmented Generation (RAG) cookbook in Anthropic's claude-cookbooks repository has a Promptfoo evaluation for this, which measures retrieval system performance in isolation.

She first defines the `ANTHROPIC_API_KEY` and `VOYAGE_API_KEY` environment variables, which are required before running an evaluation. From the cookbook's `evaluation` directory she then runs:

```
npx promptfoo@latest eval -c promptfooconfig_retrieval.yaml --output ../data/retrieval_results.json
```

Here `promptfooconfig_retrieval.yaml` is the config file for evaluating the retrieval system, and `../data/retrieval_results.json` is where the output goes. That config passes each query to custom providers, one for each retrieval method in the `guide.ipynb` notebook.